**I want to group Compliance API security posture controls by area. What categories exist?**

Each control returned by `GET /v1/compliance/organizations/{organization_id}/security_posture` has a `section` field with one of ten values:

- `capabilities`: Capabilities
- `chats_desktop_mdm`: Chats: desktop device management
- `claude_code_admin_console`: Claude Code: admin console
- `claude_code_managed_settings`: Claude Code: managed settings
- `connectors_integrations`: Connectors and integrations
- `cowork_admin_console`: Cowork: admin console
- `cowork_desktop_mdm`: Cowork: desktop device management
- `data_privacy`: Data and privacy
- `healthy_adoption`: Healthy adoption
- `identity_access`: Identity and access

The list is not closed, since more values can be added. When your code meets a `section` value that it doesn't know, give that value its own group.